Running a tool call as soon as it has streamed is risky in the Claude Messages API, because a safety classifier can still stop the response afterward. An app should hold any tool that changes something until the stream reports why it ended. In the Python SDK, the final message has that answer:

```python
response = stream.get_final_message()
safe_to_run_tools = response.stop_reason != "refusal"
```

Here `stream` comes from `client.messages.stream(...)`. For all models, a stream that the classifier stopped finishes with `"refusal"` as its `stop_reason`.